**Mixed surface values under one project**

Three different `product_surface` values can sit side by side in one project's remote session results from the Claude Compliance API (Claude Enterprise): `claude_projects`, something like `cowork_remote`, and `null`. The first marks the conversation and threads, where some scheduled task runs also take place. The others come from sessions carried over from a classic project, most of which are returned, and from scheduled task runs holding their own session, which can be returned if started on or after November 24, 2026. `null` fits a Claude Code task run. The filter producing this mix is `project_ids[]`, for new-projects-experience projects.